**What does the SDK handle for browser use?**

*I'm in TypeScript. If I use Anthropic's SDK for Claude's browser tool, which pieces are mine and which are the SDK's?*

Anthropic's TypeScript and Python SDKs include a browser toolset class, currently in beta. Your piece is the driver, the code that operates the actual browser, and you can get it two ways: start from a partner's driver or write one yourself. The SDK's piece is running the loop of tool calls and results, along with the checks that you configure. The browser still runs in your environment in either case, since the browser use tool (`browser_toolset_20260801`) is a client toolset and nothing executes on Anthropic's side. Handling the tool calls yourself through the Messages API also remains possible.